A code-review service on Claude Managed Agents hands the test analysis to a subagent. The main agent's comments appear progressively in the interface, yet the subagent's text never does, although incremental delivery is switched on for the session-level stream.

Live previews, the incremental view of text that is still being generated, are thread-scoped. A connection previews only the thread it is reading, and the session-level stream previews only the primary thread. A child thread's previews go to that child's own stream and are never cross-posted to the session-level one.

To watch the subagent write, the service opens its thread stream and opts in there:

```
GET /v1/sessions/{sid}/threads/{tid}/stream?event_deltas[]=agent.message
```

Each connection should run its own instance of the accumulator, the code that collects text fragments, so the session-level stream and the subagent's stream have one apiece.